# Channels and direct messages in Claude Tag

Claude Tag puts Claude in Slack, where people can mention `@Claude` in a channel or message it directly. A one-to-one direct message (DM) runs on the sender's own Claude account rather than on the organization's agent, and several differences from channels follow.

**Connected services.** In a one-to-one DM, Claude works with the connectors on the user's personal Claude account. The channel connections aren't the ones in use there.

**Seats.** One-to-one DMs require either a seat that includes Claude Code or, on the Enterprise plan, Cowork access on a **Standard** seat or a usage-based **Chat** seat. A mention in a real channel works regardless of seat type.

**Environments.** Since the DM depends on the user's claude.ai account and not on the organization's setup, one reply shows up there and not in channels:

> I couldn't find a Claude Code environment for your account. Set one up at claude.ai/code and try again.

Despite its wording, this usually reflects a brief lookup failure and not a missing environment. A second mention of Claude normally clears it.

**What counts as a DM.** Two places are DMs without looking like one: the **Messages** tab of the Claude app and Slack's assistant panel. Someone whose seat doesn't qualify can therefore be told that their account "doesn't have access in this organization yet" while believing they were writing in a channel.

**Group DMs.** Claude can't answer in every group DM. It replies "Group DMs aren't supported yet. Try a channel or a 1:1 DM instead." in two usual situations: a participant comes from another company through Slack Connect, or the company uses Slack Enterprise Grid and the participants have no workspace in common. A channel or a one-to-one DM is the place to ask instead.